SEP-414, the Model Context Protocol (MCP) proposal on OpenTelemetry trace context propagation (created 2025-04-25, Final), states one security implication. Trace context carried in the `_meta` field may include correlation IDs. In response, the proposal says that implementations should follow existing data-handling guidance appropriate to their environment. It points to that existing guidance rather than setting out new data-handling rules of its own.